**What goes in `.type(...)` for Claude's tool search?**

*Pretty new to the Anthropic Java SDK. The tool search builder has a `type` method and I was about to type a string into it from memory. What's the proper value?*

Use the constant nested inside the class itself: `ToolSearchToolRegex20251119.Type.TOOL_SEARCH_TOOL_REGEX_20251119`. It is set explicitly on the builder before `build()`, and the result is added to the request with `.addTool(...)`:

```java
.addTool(ToolSearchToolRegex20251119.builder()
    .type(ToolSearchToolRegex20251119.Type.TOOL_SEARCH_TOOL_REGEX_20251119)
    .build())
```

The date `20251119` appears in both the class name and the constant name. Tool search is non-beta in the Claude API's Java SDK, so import `ToolSearchToolRegex20251119` from `com.anthropic.models.messages` and send the request through `client.messages()`.